"If I only send the one delegation option I'm changing, do the others survive?" asks a developer on a warehouse robotics dashboard, whose planning assistant farms tasks out to helpers.

For an agent in Claude Managed Agents (beta; header `managed-agents-2026-04-01`), delegation lives in the `multiagent` block, and the fate of an omitted setting depends on the types involved. When the stored block and the update are both `multiagent_20261001`, a setting left out keeps its stored value. That holds at the top of the block and one level down, inside `subagents` or `workflows`. When the stored block or the update has the `coordinator` type, a setting left out takes its default, because the block is replaced whole.

Even with `multiagent_20261001` on both sides, a setting sent with a new `type`, such as `{"type": "disabled"}`, replaces the stored setting, and its omitted fields take their defaults.